**"Do not reference the search results in your answer."**

This sentence is the last instruction in the answer prompt of the Claude Cookbook's Pinecone RAG (retrieval-augmented generation) tutorial, published February 18, 2024 in Python for claude-2.1. It tells Claude to use the retrieved product descriptions without pointing to them. In the tutorial's sample run, the user asks what gifts would get a daughter more interested in science, and the claude-2.1 answer recommends age-appropriate science kits, such as a beginner chemistry set, magnet set or crystal growing kit, with no mention of the retrieved results.